**`~~knowledge base` in the HR plugin**

`~~knowledge base` is how files in the HR plugin of Anthropic's knowledge-work-plugins repository refer to whichever knowledge base tool the user connects. The plugin includes MCP (Model Context Protocol) servers for two products in this category, Notion and Atlassian (Confluence). It also lists two other options, Guru and Coda, which are not among the included servers.